API keys and other secrets must stay out of every commit to anthropics/claude-cookbooks, and sensitive data belongs in environment variables. During setup a contributor copies the example file and adds a Claude API key to the copy:

```bash
cp .env.example .env
```

A notebook reads the `ANTHROPIC_API_KEY` variable through `os.environ.get`. The ban on committing secrets and the call for environment variables are two of the security rules in the Claude Cookbooks contributing guide.